The Claude Console plays no part in obtaining or configuring Enterprise Frontier Safeguards (EFS) for Amazon Bedrock. AWS handles both: an organization gets access through AWS and completes setup through AWS. The instructions to follow are in AWS's setup guide, published at https://docs.aws.amazon.com/bedrock/latest/userguide/anthropic-efs-enterprise-data-controls.html. EFS on Bedrock is in beta, and these directions cover an organization's own use of it, as opposed to offering it to customers.